**Self-hosting the sandbox won't unlock a private MCP connection**

Say an agent needs a private MCP server that fronts a company wiki. In Claude Managed Agents (beta), Anthropic makes the connection to MCP servers, so running your own worker inside the network doesn't provide the route. The feature that does is restricted to the Claude API, regardless of environment type, and is absent from Claude Models on Google Cloud (Anthropic managed) and Claude Platform on AWS. It is the MCP tunnel, currently in research preview and gated by an access request.